**Marketing variation generation in the Claude Cookbook**

Marketing variation generation is the example that the Claude Cookbook uses for the orchestrator-workers pattern, in which a central LLM plans subtasks and worker LLMs carry them out. The example produces several styles of marketing copy for one product. It suits the pattern for three reasons: different products benefit from different marketing angles, the best variations depend on the product's features and target audience, and the orchestrator can adapt its strategy to the input instead of following a fixed template.